The MCP Registry, the official preview registry of Model Context Protocol (MCP) servers, removes spam, especially mass-created servers that disrupt the registry. Its moderation policy gives three examples of spam:

* The same server submitted multiple times under different names
* A server that does nothing but provide a fixed response with some marketing copy
* A server whose description is stuffed with marketing copy and whose implementation is unrelated